Searching for a dedicated "trim my conversation" service, the developer of an aquarium-care assistant sketches a design with two calls per turn: one to clean out old water-test results, then one to get Claude's reply.

A single call is enough. Context editing, which selectively clears content such as old tool results from a growing conversation, is offered through the Messages API. The developer adds `context_management` to the `/v1/messages` request and sends the beta header `context-management-2025-06-27`. Clearing is applied before the prompt reaches Claude.

Its status on the Messages API is beta, with support for all models on each supported platform: the Claude API, Amazon Bedrock, Amazon Bedrock (bedrock-runtime), Claude Platform on AWS, Claude Models on Google Cloud (Anthropic managed and Google managed), and Microsoft Foundry. The assistant can therefore use it with `claude-haiku-5-5` or `claude-opus-5-6` alike.